**`relaunchEnforcementHours`: the case with no waiting period (Claude Desktop)**

`relaunchEnforcementHours`, a Claude Desktop managed configuration key, gained an exception in v3.1623.0 (2026-10-20). There was no waiting period when a device-management profile first applied to an app that had started without one, provided that the profile set more than the app-behavior keys and that the app would run on that profile after restarting.